**What the EFS setup file for Amazon S3 lets you change, and what you only read**

When you connect an Amazon S3 bucket as customer-owned storage for Enterprise Frontier Safeguards (EFS, in beta), the **Create in AWS** step hands you either a CloudFormation template or a Terraform file. Review it before running it. Its contents divide into two groups.

**To read: the role policies.** Each role's policy appears in full, with every action and every condition. Two properties of the KMS permissions are worth locating:

- They apply to a single key, the KMS key that this setup file creates for your bucket.
- `kms:GenerateDataKey` and `kms:Decrypt` carry a `kms:ViaService` condition for Amazon S3 in the bucket's region. A role can therefore encrypt and decrypt with the key by way of Amazon S3 only. It can't do so by calling AWS KMS itself.

**To set: one number.** `ReviewExpiryDays` is the sole value left to you. It gives the days until Safety Case files and your team's responses expire.

| Property | Value |
|---|---|
| CloudFormation name | `ReviewExpiryDays` |
| Terraform name | `review_expiry_days` |
| Default | 2,555 days, about 7 years |
| Upper limit | 9,999 days |

An unfinished review doesn't hold a file back from expiring, so talk to your Anthropic account team before setting a low value.

Terraform users have a recurring duty. The custom value must accompany every apply, because any apply made without `review_expiry_days` puts the expiry back to 2,555 days.